Elena's data-pipeline agent has a job running in the background, and she realizes it was pointed at last month's files. She wants that particular job halted, and her interface should show when it has really ended.

In the Claude Agent SDK for Python, the conversation class `ClaudeSDKClient` has an async method for this: `stop_task(task_id)` stops a running background task identified by its ID string. The call itself returns `None`. Confirmation arrives afterward in the message stream, as a `TaskNotificationMessage` whose status is `"stopped"`. Elena therefore keeps reading messages after the call and updates her interface when that notification shows up.

```python
from claude_agent_sdk import ClaudeSDKClient


async def cancel_job(client: ClaudeSDKClient, task_id: str):
    await client.stop_task(task_id)
    # a TaskNotificationMessage with status "stopped" follows in the stream
```